Following the patterns that OAuth 2.1 established, the design for machine-to-machine authorization in the Model Context Protocol (MCP) preferred an asymmetric method over a client secret. In SEP-1046, dated 2025-07-23, that preferred method for the OAuth client credentials flow is JWT Assertions as per RFC 7523, and it carries the RECOMMENDED label, while client secrets are only allowed. SEP-1046 is a historical record with Final status, and later protocol changes are documented in the current MCP specification and its changelog.